A bookkeeper wants an AI agent to handle a vendor's website, but the job involves a login and a payment step that she prefers to complete herself. With Claude Duet, Anthropic's proactive agent for work, she can watch its browser, take over at any time, and hand it back after a step like signing or paying for something. When the research preview first opened, users couldn't see Claude Duet navigating a website, so a task like signing in may have stalled out. In eligible countries, it can sign in to sites with logins saved in 1Password. Its browser and secure form are designed not to see her credentials: she fills out the form, submits or clears it, and Claude picks up from there. Anthropic said in December 2026 that it planned to add a built-in password manager soon.